**Should a Managed Agents client exit when the session reports an error? (Rust)**

Exiting at that point is a mistake. Claude Managed Agents (beta) has its own way of saying that a session has given up: an idle or terminated event follows the error on the stream. A Rust client therefore records the problem and calls `stream.try_next().await?` again. The event concerned is the `SessionError` variant of `BetaManagedAgentsStreamSessionEvents`, and a single statement handles it: `eprintln!("Session error: {:?}", event.error)`. Leave the exit decision to the `SessionStatusIdle` and `SessionStatusTerminated` arms.